**Glossary: terms that come up with adaptive thinking on Claude Platform**

**Adaptive thinking.** Claude's way of reasoning in which it determines, for each request, whether to think and for how long.

**`thinking` parameter.** The Messages API field that requests it. Setting it to `{"type": "adaptive"}` produces a request that runs unchanged on a model that thinks by default and on a model that thinks only when asked.

**Effort.** The main control over how often and how deeply Claude thinks. Its levels are `low`, `medium`, `high`, `xhigh` and `max`.

**`max_tokens`.** The request's output limit. At effort `max` it is the sole bound on how long Claude's thinking can run.

**Tool loop.** A series of requests in which Claude calls tools and receives their results. Adaptive thinking starts over with each request, so reasoning may appear ahead of the first call, may follow any result, or may never appear.

**Zero data retention (ZDR).** A data-handling arrangement for which adaptive thinking is eligible.

**Covered Models.** The models to which restrictions on that ZDR eligibility apply.

**Stable status.** The status that adaptive thinking has on each of its supported platforms: the Claude API, Amazon Bedrock, Amazon Bedrock (bedrock-runtime), Claude Platform on AWS, Claude Models on Google Cloud (Anthropic managed), Claude Models on Google Cloud (Google managed) and Microsoft Foundry.